**Q: I'm fairly new to multiome work and keep hitting MuData errors when I set things up for scvi-tools. A labmate thinks my mudata package is simply too old. Could she be right?**

She could well be. In the bio-research plugin from the anthropics/knowledge-work-plugins repository, the scvi-tools environment setup reference lists MuData errors among its known compatibility issues and ties them to mudata versions below 0.2. Its solution is to install a newer release of the package:

```bash
pip install mudata>=0.2.0
```

That threshold matches the reference's table of minimum versions, which gives mudata 0.2.0 as required for the MultiVI model. MultiVI uses MuData, and it is set up with `scvi.model.MULTIVI.setup_mudata(mdata, rna_layer="counts", atac_layer="counts")`.